**Skill names in `additionalDirectories` and `add_dirs` (Claude Agent SDK)**

`additionalDirectories` (TypeScript) and `add_dirs` (Python) pass extra directories to a Claude Agent SDK session, and skills in those directories can receive a prefixed name. The prefix appears when the skill's name clashes with an enterprise, personal, or project skill, or with a skill in a directory added earlier. The `skills` list must then use the prefixed name. This behavior requires Claude Code v2.1.309 or later. If `../api` and then `../web` each hold a `verify` skill and no other `verify` skill exists, the Python list is:

```python
options = ClaudeAgentOptions(skills=["verify", "web:verify"])
```